**The `release` value in self-hosted Claude Managed Agents Helm values files**

`release` is a top-level setting that the Kubernetes upgrade of self-hosted Claude Managed Agents to 0.20.0 requires. First copy the server values file, `cma-server-values.yaml`, and each sandbox values file, such as `cma-values.yaml`, to the top directory of the new archive. Then add this line at the top level of every copy:

```yaml
release: 0.20.0
```

If the setting is missing, `helm upgrade` fails.